Is the end-customer identifier on a Claude request verified each time it is sent? The answer depends on the cloud platform that receives the request: some check on every request, and that behavior doesn't extend to all of them. The identifier in question is the user profile ID. Code that attributes requests to end customers should therefore be written for the checking behavior of the particular platform it calls.